**Q: When do multiple agents actually beat one?**

Anthropic names three situations in its January 23, 2026 article "Building multi-agent systems: When and how to use them," drawn from building such systems and working with teams deploying them in production.

1. Context pollution degrades performance, meaning that information from one subtask piles up in the context and is irrelevant to later subtasks.
2. Tasks can run in parallel because the subtasks are independent.
3. Specialization improves tool selection or task focus, as when specialized tools and prompts would conflict inside one agent.

In these cases, Anthropic says, multiple agents consistently outperform a single agent. Outside them, the coordination costs typically exceed the benefits.